Per-case capture is a requirement that `/claude-api hillclimb` places on every eval run of a Claude-powered app. Four items must be saved for each case:

- the full transcript
- `model`
- `usage`, covering input, output and cache token counts
- the grade dict, which holds the grading result for that case

A runner that reports only an aggregate score does not meet the requirement for this flow, which improves the app by running the eval, reading the failures and changing the codebase.